**Troubleshooting: a labeled file shows no label in the Compliance API**

*Symptom.* A file has a Microsoft Purview sensitivity label, but the Compliance API's `purview_sensitivity_labels` field is missing, is `null`, or lists nothing for it.

*Check the organization.* Labels are a beta for Claude Enterprise and need no activation, so there is no switch to look for. Some organizations do not get them, such as those with zero data retention or on a HIPAA-ready Enterprise plan.

*Check where you looked.* For project files, file metadata and chat messages never populate the field. It is always absent or `null` there. The Activity Feed might show the label.

*Check how the content reached Claude.* Some content arrives only as text and has no labels in the Compliance API. Examples are text from Claude connectors, Word and PowerPoint files in a project on claude.ai, and Word and PowerPoint files in a chat where code execution is off.

*If the field is absent or `null`.* Anthropic recorded no answer. Besides an organization that doesn't get labels, causes include an upload made before labels were on and certain ways of adding a file. The file may still be labeled.

*If the field is present, read `type`.*

- `unreadable`: the label could not be read. Damaged, password-protected, and older-format Office files are examples.
- `not_applicable`: Anthropic does not read labels from this kind of file, such as an image.
- `not_checked`: the labels were not read, as happens for files over 30 MiB, or the read did not finish.

Handle any value other than these three and `found` as `not_checked`.